On a Claude Code version older than v2.1.223, a gateway model listed as `bedrock/anthropic.claude-sonnet-4-5` or `vertex_ai/claude-sonnet-4-6` was dropped, because only IDs starting with `claude` or `anthropic` were kept. Since v2.1.223, either word can appear at any position and in any letter case, so those prefixed IDs are accepted. An ID containing neither word is still left out. This check on each entry's `id` is the filter that gateway model discovery applies before adding models to the `/model` picker.